**Default approval for built-in write tools in Claude Desktop on 3P**

By default, a write tool on one of the MCP servers bundled in Claude Desktop on third-party (3P) deployments prompts the user before every call. That per-call prompt does not apply in a task in Auto mode. From Claude Desktop 20.12914.0 onward, it also doesn't apply to most Microsoft 365 write tools in a Code session that uses Auto mode or bypass permissions mode. Administrators change this default tool by tool with the same setting that every managed server accepts, `toolPolicy`.